**Projections in the fsi-strip-profile skill**

The fsi-strip-profile skill produces strip profiles, the information-dense company profile slides used in pitch books, deal materials and client presentations, and it is part of the investment-banking plugin in Anthropic's anthropics/financial-services GitHub repository. For financial projections, it tells Claude to use Bear/Base/Bull case scenarios and to lay those three cases out in structured tables.